**I'm new to this. In the Claude Cookbook fraud-review agent built on MongoDB Atlas, what actually gets stored, and where?**

The example, which runs on Claude Managed Agents, keeps its state in four collections of one MongoDB Atlas cluster:

- `transactions` is the operational record. Each case advances from pending to approved or rejected.
- `transaction_decisions` holds the verdicts, which are immutable.
- `audit_events` is an append-only trail of what happened to each case.
- `mandate_receipts` powers double-spend detection.

To learn the current state of a case, read `transactions`. To learn what was decided and who reviewed it, read `transaction_decisions`. The history, including any escalation to a human reviewer, is in `audit_events`.